Oleg manages IT for an engineering consultancy and has deployed Anthropic's self-hosted gateway. Reading the traffic from developers who sign in to it, he sees requests in the Anthropic Messages format but with fewer beta values than he expected, and he wonders whether something is misconfigured.

This is how Claude Code behaves with Claude apps gateway sign-in. A Claude apps gateway speaks the Anthropic Messages format, yet it can route to any upstream. For that reason, when a developer signs in to one, Claude Code sends only the `anthropic-beta` values and model-capability assumptions that Amazon Bedrock and Google Cloud's Agent Platform also accept.

The contrast is with a developer who points `ANTHROPIC_BASE_URL` at a gateway. In that case Claude Code treats the gateway as the Claude API. Oleg's shorter header needs no repair; it follows from the connection method.